# Questions and Answers: Zoom Back-End Samples by Language and Data Store

The answers below draw on the catalogue of official github.com/zoom repositories kept by the Zoom plugin in Anthropic's knowledge-work-plugins repository.

**Which samples are described as Node.js?**
In the REST API group, `oauth-sample-app` is a Node.js OAuth sample. In the Webhooks group, `webhook-sample` receives Zoom webhooks in Node.js.

**Is there anything for Python or Go?**
Python is covered by `server-to-server-python-sample`, a sample of Server-to-Server (S2S) OAuth. Go is covered by `Go-Webhooks`, a Go/Fiber webhook listener.

**Which repositories involve a data store?**
PostgreSQL is where `webhook-to-postgres` stores webhooks. Redis is paired with WebSocket in `websocket-redis-example`, which sits beside the connection demo `websocket-js-sample`. S3 is the destination for `videosdk-s3-cloud-recordings`, a Video SDK sample that uploads recordings automatically.

**What OAuth starters exist?**
User-level OAuth has `user-level-oauth-starter`, and S2S OAuth has `server-to-server-oauth-starter-api`. A separate utility, `server-to-server-oauth-token`, generates S2S tokens.

**Where is webhook validation shown?**
The repository `zoom-webhook-verification-headers` pairs custom header auth with webhook validation.

**Are any samples built around a use case?**
Webinar registration with rate limits is the subject of `sample-registration-app`. The unified build flow is showcased by `task-manager-sample`. On the Video SDK side, `VideoSDK-Web-Telehealth` is a starter kit for telehealth.

**Where is the API documented?**
API v2 documentation is in the zoom/api repository.